Up on a roof, a solar installer asks a wiring assistant something, works for twenty minutes, then asks a follow-up that the server can no longer attach to the earlier exchange. The developer starts sketching a special "restore" request. None is needed. For message threads, the Messages API beta on Claude Platform, recovery is called a replay, and a replay simply opens a new thread with the same call as turn one:

```python
reply = client.beta.messages.create(
    model="claude-opus-5-6", max_tokens=16000,
    cache_control={"type": "ephemeral"},
    system=SYSTEM,
    messages=history + new_messages,
    thread={"type": "create"},
    betas=["message-threads-2026-08-12"],
)
```

In this Python code, `history` is the app's own transcript, `new_messages` is the installer's follow-up, and `SYSTEM` is the system prompt, which create requests include. Afterwards, `reply.id` replaces the stored id, and later turns continue from it. The exception is a reply with `stop_reason == "refusal"`, which is not continued.